**Q: Finance wants a ranked list of what each Claude Enterprise member has spent since June 1, 2026. Do I need to aggregate and sort it myself?**

The cost endpoint of the Usage and Cost Analytics API does both. Start the range at the first of the month, restrict it to user actors, and group by actor. You get one row per member, highest spend first by default. In the Python SDK:

```python
import anthropic

client = anthropic.Anthropic()

cost_rows = client.beta.organization.analytics.cost.list(
    starting_at="2026-06-01T00:00:00Z",
    actor_types=["user_actor"],
    group_by=["actor"],
    limit=1000,
)
```

Run during June, this gives month-to-date spend. The key needs the `read:analytics` scope, and results are paginated, so go through every page to cover all members.